On a slow uplink, a support bot built on the Claude API may transmit its long accumulated history again at turn forty, although nearly all of that history is read from the prompt cache. A cache hit saves the model's reprocessing only. The full upload still happens on each call, and the API works through the entire payload once more before the model begins. That repeated transfer is how calls behave when no message thread is in use; a thread limits later calls to new messages.